# How to set up Qt5 for the Zoom Video SDK on Linux

The video-sdk skill in the partner-built Zoom plugin, kept in Anthropic's knowledge-work-plugins GitHub repository, includes a troubleshooting guide for Qt5 dependencies on Linux. It lays out the setup in four steps: extract the SDK, copy its bundled Qt5 libraries, create unversioned symlinks, and set the library path.

**Step 1: Extract the SDK.** Unpack the x86_64 archive and move into the directory it creates, where the remaining work takes place.

```bash
tar -xf zoom-video-sdk-linux_x86_64.tar.xz
cd zoom-video-sdk-linux_x86_64
```

**Step 2: Copy the Qt5 libraries.** The bundled libraries are found among the SDK samples. Copy them into the SDK library directory.

```bash
cp -r samples/qt_libs/Qt/lib/* lib/zoom_video_sdk/
```

**Step 3: Create the symlinks.** An unversioned symlink is a link whose name drops the trailing `.5` and points to the versioned file. Run the loop from inside the library directory, then list the results to verify them.

```bash
cd lib/zoom_video_sdk

for lib in libQt5*.so.5; do
    ln -sf $lib ${lib%.5}
done

ls -la libQt5*.so
```

The result should include links such as `libQt5Core.so -> libQt5Core.so.5` and `libQt5Gui.so -> libQt5Gui.so.5`.

**Step 4: Set the library path.** Append the SDK library directory to `LD_LIBRARY_PATH`, the environment variable that lists directories to search for shared libraries. Replace `/path/to` with the real location of the directory.

```bash
export LD_LIBRARY_PATH=$LD_LIBRARY_PATH:/path/to/lib/zoom_video_sdk
```